# A Conversation in a Research Lab About Model Availability

**Graduate student:** I tried to rerun last year's benchmark on the Claude API, and every call to `claude-sonnet-4-20250514` fails.

**Lab engineer:** That identifier is Claude Sonnet 4. Anthropic retired it on June 15, 2026, and from then on all Claude API requests to it returned an error. The recommended upgrade was Claude Sonnet 4.6.

**Student:** What about my comparison arm on `claude-opus-4-20250514`?

**Engineer:** Claude Opus 4 was retired the same day with the same result. For that one the recommendation was Claude Opus 4.8.

**Student:** A replication needs the original models, though.

**Engineer:** Researchers could request ongoing access to Claude Sonnet 4 and Claude Opus 4 through the External Researcher Access Program. It is a request, so put it in before you plan the runs.

**Student:** For the new experiments I wanted Claude Fable 5, but a colleague said it was unavailable.

**Engineer:** That news is stale. Anthropic restored access to Claude Fable 5 and Claude Mythos 5 on July 1, 2026. Claude Mythos 5 had launched on June 9, 2026 for Project Glasswing participants, while Claude Fable 5 was open to all customers.

**Student:** The new tasks use the code execution tool, version `code_execution_20260120`. Which models can run it?

**Engineer:** When SDK support arrived on June 18, 2026, that version was available on Claude Fable 5, Claude Mythos 5, Claude Opus 4.5 and newer, and Claude Sonnet 4.5 and newer. Claude Sonnet 4 and Claude Opus 4 were not on that list. The support landed in the Python, TypeScript, Go, Java, Ruby, PHP and C# SDKs, so your Python harness is covered.